A litigation counsel at a construction materials company oversees many disputes, most run by outside firms. A new letter arrives from a contractor whose name sounds familiar, and she worries about treating it as fresh when it may tie into something already underway.

The litigation-legal plugin in Anthropic's anthropics/claude-for-legal repository builds that check into triage, its analysis of an incoming item. Each triage of correspondence in the `inbound/` folder cross-checks `matters/_log.yaml`, the log of tracked matters, for related ones. A matter counts as related when it has the same counterparty or an overlapping subject.

If a related matter exists, the triage flags it and offers to add the item as a related_matter entry. Because this is an offer, she decides whether the contractor's letter gets linked to the existing dispute.